**Do earlier reasoning and threads carry over to background tool calls?**

A conversation whose history contains Claude's earlier reasoning can use async tools on the Messages API, since thinking blocks in past responses are supported. Care is needed with changes to a started conversation, such as introducing the wait tool late or removing a previous call or result. Threads have only limited support. Learn those limits before sending the field or altering an earlier message in requests that use it. That request field is named `thread`.